Before building on the Zoom Meeting SDK for Windows, a developer needs Windows 10 or later, Visual Studio 2019/2022 or later and a C++ development environment, with vcpkg to manage dependencies. A Zoom app holding Meeting SDK credentials, namely the Client ID and Secret, is needed as well. Generating the JWT token is left to a separate skill called `zoom-oauth`. These requirements come from `zoom-meeting-sdk-windows`, a skill in the Zoom plugin in Anthropic's `knowledge-work-plugins` repository.